**A long-running turn that stops partway**

Long-running turns in the beta Claude Messages API can be paused by the API itself. The way forward is a new request that returns the paused response without modification, placed as `assistant` content at the end of `messages`; the same request carries the resumption token or has `resumption` disabled. A client recognizes this situation by reading the response's `stop_reason` field, which holds the value `"pause_turn"`.